"Claude on Google Cloud" is a course in Claude Academy about working with Claude through Vertex AI, which is part of Google Cloud. Its first module, "Accessing Claude with the API", contains a lesson titled "Vertex AI Setup", placed right after "Accessing the API" and just before "Making a request". Later modules move on to subjects such as prompt engineering, tool use and agents.